Given room for 128,000 tokens per turn, coding agents on Anthropic's internal repository tasks rarely used even an eighth of it. The share of turns over 16,384 tokens was 1.7% (303 of 17,750) for Claude Fable 5.2, 0.56% for Claude Opus 5.5 and 0.46% for Claude Fable 5.1. Past 64,000 tokens there were 7 turns from Fable 5.2, 2 of 14,331 from Fable 5.1, and zero from Opus 5.5, whose longest turn was around 61,000. These turn-length figures come from the 128,000-token runs of Anthropic's output-cap benchmark.